An accounting firm's month-end bookkeeping helper is built on Managed Agents. After one turn is refused, the developer recalls a token that makes retrying on another model cheaper and looks for a place to pass it in.

Managed Agents has no such place. The token comes from fallback credit, a beta (`fallback-credit-2026-07-01`) that exists only on the Messages API. There, a refusal's `stop_details.fallback_credit_token` can be passed on a retry to a permitted fallback model, and the input that the first model read from its cache is billed at the read price.

With Managed Agents, the refused turn is handled separately, following Claude Platform's guidance on refusals and fallback, and fallback credit plays no part. If the firm also has code that calls the Messages API directly, that code can use the token.